**A plugin that is installed but misbehaving**

A support engineer is helping a colleague whose Claude Code plugin doesn't seem to work. Instead of guessing, she asks for the output of one command:

```bash
claude plugin list --json
```

Four fields help with diagnosis, each appearing only when it applies. `errors` is an array of strings describing load errors. `notes` is an array of warnings that are not load errors, for example authoring issues or packages that aren't installed. `errorDetails` holds one object per `errors` entry, with a diagnostic `type` and the names involved, such as the plugin, marketplace, server, or file. `noteDetails` does the same for each `notes` entry.

From Claude Code v2.1.349, some `errorDetails` objects also include `cause`, which names what went wrong with values like `not-enabled` or `not-cached`. Only some objects have it, so she doesn't expect it everywhere.